**Q: Each ticket in our support product should kick off a Claude agent run and show progress live. Where does that logic go?**

Put it in your application code, using an Anthropic SDK. Sessions and events form the data plane of the Claude API: dynamic resources used on every task or every turn, unlike the relatively static agents and environments that you manage with the `ant` CLI. For your product, create one session per ticket, stream its events to show progress, and react to tool calls as they arrive. The typical SDK calls are `sessions.create()` to start a session, `events.stream()` to receive events and `events.send()` to send them. `ant` hits the same API, but per-task calls belong where your application runs.